After porting a warehouse stock assistant to Claude Managed Agents (beta), Devin notices that his inventory lookup function never gets called. He described the lookup on the agent, and under the Claude Agent SDK that kind of function simply ran whenever the agent asked for it.

The cause is a change in who does the dispatching. The Agent SDK calls functions defined with `@tool` automatically. In Managed Agents, the lookup is a custom tool, declared as `{"type": "custom", ...}` on the agent. Its function still executes in Devin's own process, but nothing invokes it for him.

His client has three jobs. It reads the `agent.custom_tool_use` event from the session's event stream, runs the inventory function itself, and explicitly sends the outcome back as a `user.custom_tool_result` event. Adding a branch for `agent.custom_tool_use` to his event loop supplies the step he was missing.